`user.interrupt` normally halts a running agent in Claude Managed Agents, but it has no effect on a session paused at its budget, meaning that all threads are paused at the cap. The platform accepts the event and then ignores it. It is never persisted, it is absent from the event list, and the session's state stays as it was. Continuing requires raising or removing the budget.